**Q: I edited `devcontainer.json` to include the Claude Code feature and saved it. Is that enough, or is there another step before I can run `claude`?**

Saving the file isn't enough, because the dev container has to be rebuilt after you add the Claude Code Dev Container Feature. In VS Code, open the Command Palette with `Cmd+Shift+P` on Mac or `Ctrl+Shift+P` on Windows and Linux, and run **Dev Containers: Rebuild Container**.

If you work with another tool, such as GitHub Codespaces, the Dev Containers CLI or a different IDE, use that tool's own rebuild action. After the rebuild, open a terminal in the container and run `claude` to sign in to Claude Code.